**Option B of scArches model surgery: retraining on combined data**

Option B is the alternative surgery approach in the scArches (single-cell architecture surgery) guide of the scvi-tools skill in Anthropic's bio-research plugin, suggested when the query is large. It trains a new scVI model on `adata_combined`, the concatenated reference and query cells, using the `counts` layer and the `dataset` column as batch key. The guide warns that this "doesn't preserve reference exactly but may give better results".

```python
scvi.model.SCVI.setup_anndata(
    adata_combined,
    layer="counts",
    batch_key="dataset"
)
new_model = scvi.model.SCVI(adata_combined, n_latent=30)
new_model.train(max_epochs=200)
```